# Discovering MCP servers through a standardized document

Discovery of Model Context Protocol (MCP) servers by way of a standardized document is the subject of one MCP working group. David Soria Parra and Sam Morrow Drums lead the effort, and `#server-card-wg` is where it lives on Discord. The standardized document is called a Server Card, and the working group takes the same name.